**What exactly do I enter to allow only our approved plugin repo as a marketplace in Claude?**

As an Owner of a Team or Enterprise organization, open **Organization settings > Claude Code** and edit **Managed settings**. Add `strictKnownMarketplaces` for the allowlist, `blockedMarketplaces` for the blocklist, or both. An entry for a GitHub repository looks like this:

```json
{ "source": "github", "repo": "your-org/approved-plugins" }
```

Consider your developers before saving. Besides governing repositories added in claude.ai, the lists are applied by Claude Code to its own marketplaces, and that includes Anthropic's official one. If a member installed a plugin in Claude Code from a marketplace your lists don't permit, that plugin stops loading. Keeping the official marketplace means allowing it alongside your own.